Anthropic's Code Modernization Playbook compares modernized applications with the legacy ones they replace on how well they scale. It says that organizations using modern programming languages, frameworks and architectures create applications that handle increased workloads more efficiently than their legacy counterparts. The playbook adds that such applications often do so with fewer resources and lower operational costs; it says "often" and does not present those savings as universal.